`group_by[]` names the dimensions by which `GET /v1/organizations/analytics/usage_report`, the legacy Claude Enterprise token usage endpoint, breaks out each time bucket. It accepts nine values: `claude_tag_category`, `claude_tag_user_id`, `context_window`, `inference_geo`, `model`, `product`, `rbac_group_id`, `slack_channel_id` and `speed`. The parameter is optional and defaults to no grouping, which yields one total per bucket. A grouped bucket reports at most its top 100 groups.

```http
GET /v1/organizations/analytics/usage_report?starting_at=2026-03-01T00:00:00Z&group_by[]=product&group_by[]=model
```